**`x-mcp-header` on event subscription arguments**

`x-mcp-header` is an annotation that MCP's Streamable HTTP transport defines for tool parameters. The Events extension proposal (SEP-3415, created 2026-10-05) says a server MAY also apply it to properties in an event type's `inputSchema`, the schema for subscription arguments. Annotated arguments, such as a region or a tenant, become visible in headers so that intermediaries can route and apply policy without parsing the request body. Network intermediaries can read those header values, so servers SHOULD NOT annotate arguments that may hold sensitive data, for example a filter on a sender address.